**My label comparison never matches. I stored our Purview label GUID uppercase with curly braces. What format does the Inference hooks file frame use?**

Lowercase, with no braces. In a file frame (Claude Enterprise, file checks in beta), an entry in `sensitivity_labels.labels` with `type` `"mip"` is a Microsoft Purview Information Protection label, and it looks like this:

```json
{
  "type": "mip",
  "label_id": "33333333-3333-3333-3333-333333333333",
  "entra_tenant_id": "44444444-4444-4444-4444-444444444444"
}
```

`label_id` is the label's GUID. `entra_tenant_id` is the GUID of the tenant that the label names, written in the same lowercase, brace-free form. It is `null` when the label doesn't name exactly one tenant as a GUID, so handle that case in your code. Normalize your stored GUIDs to this format and the comparison will line up.